**Q: Once an MCP SEP is `in-review`, is it a straight yes or no from the working group?**

Neither part is quite right. In the Model Context Protocol (MCP) project, the Core Maintainers decide on a Specification Enhancement Proposal (SEP) that has reached `in-review`, the status for formal review, even when a working group sponsored it. Three outcomes are possible: the SEP is accepted, it is rejected, or it is returned with feedback, which moves it back to `draft`. After a decision to accept or reject, the sponsor, meaning the person acting for the sponsoring group, records `accepted` or `rejected` in two places: on the pull request and in the SEP's header.